**Our system prompt starts with the current time, and our tool list sometimes comes out in a different order. Harmless for Claude's prompt caching, right?**

Neither one is harmless. Prompt caching on the Claude API reduces latency and cost only when the beginning of the prompt is byte-for-byte identical to a recent request. A timestamp interpolated into the system prompt changes those bytes whenever the time changes, and a reordered tool changes them even though the same tools are present. Editing an earlier message in the conversation has the same effect.

Each of these can invalidate the cache silently. To learn which one is affecting you, use cache diagnostics, the Claude API feature that compares two consecutive requests and reports whether the model, system prompt, tools, or message history diverged.